Developers who prefer the command line to a Python or TypeScript script can still get an accurate Claude token count for a file. They supply a model ID, a user message pointing at the file, and `input_tokens`, the field that holds the count. The tool is the `ant` CLI and the subcommand is `ant messages count-tokens`. Counts are model-specific, so this one applies to `claude-opus-5-6`.

```sh
ant messages count-tokens --model claude-opus-5-6 --message '{role: user, content: "@./CLAUDE.md"}' --transform input_tokens -r
```